**List External Storage: beta status and headers**

The List External Storage endpoint, `GET /v1/organizations/external_storage`, belongs to the beta part of the Claude API. Its example requests, both for the Claude API and for Claude Platform on AWS, carry an `anthropic-beta` header with the value `efs-2026-10-01` and an `anthropic-version` header with the value `2026-10-21`. The `anthropic-version` header is marked optional.

```
anthropic-version: 2026-10-21
anthropic-beta: efs-2026-10-01
```